An Owner holding the OAuth values for an MCP tunnel server in Claude Enterprise needs a new connector. In claude.ai, any old one is removed under **Organization settings > Connectors**, which forces members to reconnect. **Add** or **Add connector** then starts a custom connector, of type **Web** if the dialog asks. After the URL, name and authentication settings, the Owner opens **Advanced** where present and finds the switch under **OAuth client**, with OAuth as the **Sign-in method**. That switch is **Tunnel OAuth configuration**. The values, fixed once added, and any client ID go in before clicking **Add**.